At a small travel-booking company, a junior engineer named Leo keeps messaging his boss to get a new key issued or a callback address changed. He also wants to check how much his integration is spending without waiting for someone to send a screenshot.

Leo's needs line up with the Limited Developer role in the Claude Console. That role can use the playground and Claude Code, manage API keys and webhook endpoints, view usage and cost data, manage vaults and credentials, and view MCP tunnels. With it, Leo handles keys and webhook endpoints himself and reads cost figures directly. Viewing session traces and downloading files appear on the Developer role's list rather than this one. An Admin makes the assignment, because managing users and roles belongs to the Admin role.